**The agent is paused and its sandbox is dead, so why bother rotating keys? Self-hosted Claude Managed Agents, for context.**

Whatever the sandbox could read may now be in the hands of the code that ran there, and stopping the sandbox doesn't revoke those credentials. The last step of a manual stop on self-hosted Claude Managed Agents is to revoke and replace each credential that the sandbox could read. One example is the environment key of a worker that polls for work. The server API key deserves particular attention: code that has it can unpause agents, so your pause isn't dependable while a leaked copy of that key is still valid.